**Manifest URL parameter channel for Office agents**

The manifest URL parameter channel configures a custom OpenTelemetry collector in a direct provider deployment of Office agents on Microsoft Office (Amazon Bedrock, Google Vertex AI, or a gateway). The keys `otlp_endpoint` and `otlp_headers` are appended as query string parameters to the taskpane URL in the custom add-in manifest, with the values URL-encoded:

```
https://<addin-host>/taskpane.html?otlp_endpoint=https://otel-collector.your-domain.com&otlp_headers=Authorization=Bearer%20<token>
```

Every user who installs the manifest receives this configuration. Entra claims or a bootstrap response override it if they also supply a value.